**If someone on our cloud team deletes the IAM role Anthropic uses for our customer-owned storage bucket, we'll get `external_storage.failed`, correct?**

Don't count on it. A removed or changed IAM role can leave Anthropic's daily check with no result at all. Until a check reaches a result, you might miss both `external_storage.failed` and `external_storage.recovered` from organization webhooks (beta, Claude API), and `status.healthy` keeps its earlier value.

The sign to watch is `status.last_checked_at`, the time of the latest check that reached a result, which stops moving. Read it with the Admin API's `GET /v1/organizations/external_storage/{external_storage_id}` and the header `anthropic-beta: efs-2026-10-01`. If it has stalled, check the roles that give Anthropic access.